**Moving a profile to a different workspace: edit first or sign in first?**

*I have a profile named `other-ws` in `ant`, the command-line tool for the Claude API. It needs a token for a different workspace. Which step comes first?*

Edit first, then sign in. A profile keeps its workspace for later sign-ins, so record the new workspace ID before you authenticate:

```bash
ant profile set workspace_id wrkspc_01... --profile other-ws
ant auth login --profile other-ws
```

The first command updates the profile config only. The second mints a token for the new workspace, and it has to run under the same profile. A sign-in that names a profile also makes that profile active, so run `ant profile activate default` afterward if `default` is your day-to-day profile.